**Q: I figured the Rootly connector was purely for firefighting, and that setup work like custom forms or dashboards wasn't covered. Am I wrong about that?**

That belief is mistaken. The Rootly MCP server, which connects AI agents such as Claude to the Rootly incident management platform, lists tools for catalogs, forms and configuration on its Claude marketplace page. For catalogs there are `create_catalog` and `create_catalog_entity`. Forms and fields have five tools: `create_custom_field`, `create_custom_form`, `create_form_field`, `create_form_field_option` and `create_form_set`. Three more cover other configuration objects, namely `create_cause`, `create_dashboard` and `create_environment`. Both of the examples you raised have a matching tool, with `create_custom_form` for forms and `create_dashboard` for dashboards.